**Declaring a new kind of persistent state for the email agent**

To define data that the Claude Agent SDK email agent demo would store and display, such as a list of meetings, an undated design proposal has the developer write a TypeScript file that exports a constant named `config`. That constant gives an identifier, a display name, a starting value and, optionally, a description:

```typescript
export const config: UIStateTemplate<MeetingCalendarState> = {
  id: "meeting_calendar",
  name: "Meeting Calendar",
  description: "Tracks events and meetings",
  initialState: { events: [] }
};
```

The type argument, here `MeetingCalendarState`, sets the type of `initialState` and falls back to `unknown` when omitted. The proposed interface behind this is `UIStateTemplate<T>`.